# Decision guide: which `hookSpecificOutput` fields can a Python Agent SDK hook return?

Hook callbacks in the Python Agent SDK (`claude-agent-sdk`) can put event-specific data under the `hookSpecificOutput` key. Its type, `HookSpecificOutput`, is a discriminated union of `TypedDict` classes, which means one field, `hookEventName`, selects the member and so decides which other keys are valid. Start from the event and pick fields from its set.

| `hookEventName` | Other fields |
| :- | :- |
| `"PreToolUse"` | `permissionDecision`, `permissionDecisionReason`, `updatedInput`, `additionalContext` |
| `"PostToolUse"` | `additionalContext`, `updatedToolOutput`, `updatedMCPToolOutput` |
| `"UserPromptSubmit"` | `additionalContext`, `sessionTitle`, `suppressOriginalPrompt` |
| `"PermissionRequest"` | `decision` (required) |
| `"PostToolUseFailure"`, `"Notification"`, `"SubagentStart"`, `"Stop"`, `"SubagentStop"` | `additionalContext` |

The table covers nine events; the union also has types for other events that are not listed here.

**To rule on a tool before it runs,** return the `PreToolUse` type. `permissionDecision` takes `"allow"`, `"deny"`, `"ask"` or `"defer"`, and `updatedInput` takes a dict.

**To supply updated tool output,** return the `PostToolUse` type and choose `updatedToolOutput`, which works for every tool. `updatedMCPToolOutput` is limited to MCP (Model Context Protocol) tools.

**To give a session title from a prompt hook,** return the `UserPromptSubmit` type with the string `sessionTitle`. Its `suppressOriginalPrompt` field is a boolean.

**To answer a permission request,** return the `PermissionRequest` type. Its `decision` is a mandatory `dict[str, Any]`.

**To add context,** use the optional `additionalContext` string. Eight of these nine types have it, and five have nothing else beside `hookEventName`. `PermissionRequest` is the one that lacks it.